Placement tests at a language school are scanned as A4 sheets at 130 DPI, and software crops each answer box using pixel positions from a standard-resolution-tier Claude model. The crops miss. The developer checked that 1075×1520 px is under the tier's 1,568 px edge limit and concluded that Claude saw the scan unchanged.

A second, independent limit applies. Claude counts visual tokens as `⌈width / 28⌉ × ⌈height / 28⌉`, and the standard tier allows 1,568 of them. This scan costs `39 × 55 = 2145`, so Claude shrinks it to 924×1307 and reports positions in that smaller image. Missing this token-triggered resize is the most common cause of misaligned coordinates.

The fix is to test both limits for every scan. Then either upload the sheet already resized to 924×1307 and crop from that copy, or rescale the returned coordinates from 924×1307 up to 1075×1520.